The customer link on an Enterprise Frontier Safeguards (EFS) workspace binds it to exactly one customer, for good. On Claude Platform you set it at creation, either with `user_profile_id` in the Admin API request or by selecting **Use this workspace exclusively for one of your customers** under **Create workspace** in the Claude Console. Afterward the customer can't be changed or removed. Never reuse the workspace and its user profile for someone else, because the newcomer's safety data would go to the first customer's bucket and key.